The change files of a non-baseline variant (`change.md`, `change.patch` and the before/after snapshot pairs) supply the content of the Harness Changes panel in the claude-api skill's eval report. A non-baseline variant is a modified version of the Claude app, stored in a directory such as `v1`. The report builder does not treat these files as mandatory: if a variant lacks them, no error is raised and a report is still produced. The only sign of the gap is a Harness Changes panel with nothing in it.